**What's inside `auth.mcp_oauth.refresh`?**

On the `anthropic_beta_vault_credential` data source in the Anthropic Terraform provider (public beta), `auth.mcp_oauth.refresh` is the refresh token configuration of an MCP OAuth credential, if that credential supports token refresh. It exposes five read-only attributes:

- `client_id` is the OAuth client ID used when refreshing the access token.
- `resource` is the OAuth resource indicator.
- `scope` is the OAuth scope for the refresh request.
- `token_endpoint` is the token endpoint URL used to refresh the access token, and it is marked Sensitive.
- `token_endpoint_auth` is a nested attribute containing `client_secret_basic`, `client_secret_post` and `none`.

The first four are Strings.